**Q: Does `/doctor` in Claude Code just check whether the install is broken, or does it look at more than that?**

It looks at more. For installation health, the `/doctor` setup checkup looks for duplicate or leftover installs, `PATH` problems and unparseable settings files, and it checks whether a newer version is available on your release channel.

It also reviews extensions: unused skills, MCP servers and plugins are compared with their context cost, and slow hooks are flagged.

On permissions, it makes two offers. One is to set auto mode as your default permission mode, and the other is to pre-approve read-only commands that keep getting denied. The checkup covers `CLAUDE.md` files as well. Claude reports what it found and asks for confirmation before changing anything.